**`usage.active_seconds` and `stats.active_seconds` compared**

`active_seconds` appears twice in a Claude Managed Agents (beta) session object, such as the one returned by `POST /v1/sessions`, and the two fields treat concurrent threads differently. `usage.active_seconds` counts overlapping activity once. `stats.active_seconds` adds up each thread's own active time. If two threads run during the same 10 seconds, the `usage` field grows by 10 and the `stats` field grows by 20. Runtime cost is priced on `usage.active_seconds`, so that is the field to consult for cost questions.